**Vocabulary lesson: four terms for refused Claude API requests**

Developers who handle refused requests on Claude Platform meet four terms. Refusals, fallback and fallback credit are related features, and each has fields, rules and limits of its own. The fourth term, fallback model, names a role that a model plays during fallback.

**Refusal.** The outcome when a request to the Claude API is refused. The other three terms describe what can follow it.

**Fallback.** The handover of a refused request to another attempt. Claude Platform supports two kinds. In server-side fallback, the request carries the `fallbacks` field. In client-side fallback, middleware in the SDKs performs the retry.

**Fallback model.** The model that takes over a refused request. Anthropic specifies which models can take over, and also what to change in the request when one does. Choosing a fallback model therefore raises two questions: whether that model can take over, and which parts of the request need adjusting for it.

**Fallback credit.** A feature built around a credit token, which a refusal can have. Redemption follows rules in three areas: when a refusal has a token, what a retry must match, and how each mode and platform handles it.

One sentence can use all four terms: "The refusal had a credit token, we fell back to a fallback model, and we checked what the retry must match to redeem the fallback credit." The change of model in that sentence falls under the fallback model rules, and the redemption falls under the fallback credit rules.